Invoice systems, admin consoles, legacy portals and internal tools may offer no API to connect to. Anthropic's way into such systems is the browser itself: Claude in Chrome uses the person's existing logins and operates on the current tab. A task that spans several pages is handled through Claude's tab group, since every tab dragged into that group becomes part of what Claude works across.